**Self-check asserts in the MongoDB Atlas fraud-review notebook**

The self-check in the Claude Cookbook fraud-review notebook for Claude Managed Agents is a set of Python asserts placed after the decisions are read back from MongoDB Atlas, so an unexpected run fails loudly. `decided_lanes` is the set of case categories (lanes) that received a verdict, `PENDING` lists the flagged transactions, `decisions` and `audits` are the run's records, and `overrides` holds cases where the human differed from the agent. `AUTO_APPROVE` mode simulates the reviewer and must show the seeded override on `txn-review-struct`.

```python
assert decided_lanes == {"clean_approve", "clear_reject", "high_value", "ring", "structuring"}, (
    f"expected all 5 lanes decided, saw {sorted(decided_lanes)}"
)
assert len(decisions) == len(PENDING), f"expected {len(PENDING)} decisions, got {len(decisions)}"
assert sum(1 for a in audits if a["event_type"] == "escalated_to_human") >= 1, (
    "expected >=1 escalation"
)
if AUTO_APPROVE:
    assert overrides, "AUTO_APPROVE run should show the seeded override on txn-review-struct"
```